**`jwks_polling_disabled_at` on a federation issuer**

`jwks_polling_disabled_at` is a date-time or null field on the Claude API's `FederationIssuer` object for workload identity federation. When it is set, Anthropic's JWKS poller has paused polling for that issuer after repeated fetch failures. Once the upstream JWKS endpoint is fixed, re-enable polling by sending the value below via the issuer update endpoint (POST). A Console session may be needed if the issuer backs a rule with any scope other than `workspace:developer` or `workspace:inference`.

```json
{ "jwks_polling_disabled": false }
```